**Q: My Python agent worked fine until I had it open a screenshot, and now it dies with this. Is my JSON broken?**

```
Fatal error in message reader: Failed to decode JSON: JSON message exceeded maximum buffer size of 1048576 bytes
```

Despite the mention of decoding, this Claude Agent SDK error is a buffer overflow: a message was larger than the buffer allowed. The 1048576 in the text is the default 1MB value of `max_buffer_size`. Raise that option in `ClaudeAgentOptions` whenever the agent handles images or large tool outputs. For example, this sets it to 10MB:

```python
from claude_agent_sdk import ClaudeAgentOptions

options = ClaudeAgentOptions(
    allowed_tools=["WebSearch", "Read"],
    max_buffer_size=10 * 1024 * 1024,
)
```